**Finding and fixing the edits in an existing harness**

A developer whose application loses reasoning on Sonnet 5.5, Claude Fable 5.2 or another preserved-thinking model needs to learn which of its rewrites of earlier content invalidate `thinking` blocks. The procedure fixes scope, quality bar and baseline first. It then finds the edits, confirms them from what the Claude API itself returns, repairs one at a time, and proves each repair the same way. At the end the developer receives a break profile and the changes made. The Claude API skill runs this procedure with the following command:

```
/claude-api preserved-thinking-migration
```